**Someone clicked Rotate token in the Claude Console this morning, then one of our VMs rebooted, and now its tunnel won't come back. Related?**

Very likely. **Rotate token**, on the tunnel detail page, is how you rotate an MCP tunnel token without programmatic access, and it invalidates the current token immediately. From then on, any host whose cloudflared container restarts, through a crash or a reboot, can't reconnect until it has the new token.

On each host, go to `mcp-tunnel/`, set the new value and restart cloudflared:

```bash
export TUNNEL_TOKEN='eyJ...'
docker compose up -d cloudflared
```

Do this promptly on every host, including those that still look healthy, since they are exposed to the same failure. This applies to Docker Compose deployments of MCP tunnels on Claude Platform, a research preview.